Under the Early Reachability Audit checklist in the Claude Security plugin, every inventory item records four things: the boundaries it is early against (reachable before), the configuration required or none, its sensitivity properties and its complexity numbers. Each item is also classified with recorded evidence as intended-early, unintended-early or unknown. Intended-early code must run before the boundary to do its job, while unintended-early code has no such need. Unknowns are queued for the user.